`claude mcp remove` deletes an MCP server entry from Claude Code, and it is the first step in changing a server's scope. Scope, the setting that decides who can use the server and in which projects, is fixed once the server has been added. Moving a server named `rooms` from user scope to project scope therefore takes a removal followed by a fresh add, with the add run in the repository's root folder:

```bash
claude mcp remove rooms --scope user
claude mcp add --scope project rooms -- \
  uvx --from "mcp[cli]==2.4.0" mcp run path/to/server.py
```